The director of a city planning department wants a spreadsheet for the quarterly review showing which staff members used Claude, in which product, and on which model. He is the Organization Owner for the department's Claude for Government account and has no wish to write code.

The Breakdown tab in Claude for Government covers this. Anthropic announced it on Dec 17, 2026 as a beta feature for Organization Owners. Opening the tab shows usage and estimated spend split three ways: by member, by product, and by model. The figures can be downloaded as a CSV file, which he can open in his spreadsheet program. He does not have to prepare his planners for anything new, because Anthropic states that nothing changes for members.